A portfolio manager reading a post-earnings note wants to know quickly whether anything new could go wrong with a holding, and whether last quarter's worries have eased. In Anthropic's financial-services repository, the earnings-reviewer plugin's earnings-analysis skill reserves a place for that in its Word report template. Within pages 6-7, the Updated Investment Thesis pages, a Risks Update takes half a page. It answers two questions briefly: have any new risks been identified, and have existing risks been mitigated or worsened?

The same pages embed 1-2 charts. Chart 7 sets the valuation against its history, and Chart 8 compares estimate revisions. The manager can therefore turn to pages 6-7 for the short risk assessment and for one or both of those charts, next to the pillar-by-pillar review of the thesis.